**One set of prompting patterns, two models**

A developer who maintains an agent prompt tuned on Claude Fable 5 may wonder whether a rewrite is due, and which newer models share the same advice. No rewrite is expected: the unchanged prompt should work well on Claude Fable 5.1. Some behaviors did shift, including how often the model narrates its tool use and how it formats chat replies, and targeted prompt adjustments exist for each. Anthropic describes those behavioral differences and their remedies together for two models, Claude Fable 5.1 and Claude Mythos 5.1.